**Delete and re-upload: replacing an uploaded plugin**

Deleting and re-uploading removes a file from all versions of a plugin that a Claude Team or Enterprise organization uploaded. In **Organization settings**, an Owner:

1. Deletes the plugin from the menu at the end of its row on the **Inventory** tab or **Plugins** page.
2. Uploads the fixed plugin.
3. Sets its availability again, including any group settings.

Until the third step is done, the plugin uses the marketplace's **Default access**. A password or key that was in the file should be changed before any of this.